**Q: MCP server prompts are fixed text, aren't they? I figured I'd need a separate one for each document I want reformatted.**

One prompt can cover all the documents, because prompts can take parameters. On an MCP (Model Context Protocol) server, a prompt is defined by a function, and that function can accept parameters whose values are inserted into the prompt. A document formatting prompt written in Python might expect a `doc_id`:

```python
def format_document(doc_id: str):
    # The doc_id gets interpolated into the prompt
```

When a client requests this prompt through `get_prompt`, it supplies a value for `doc_id`, and that value is interpolated into the prompt text. Requesting the same prompt with a different `doc_id` produces messages about a different document.